**Can subagents use Skills?**

Subagents in Claude Code and the Agent SDK can access and use Skills just like the main agent, Anthropic states in its March 5, 2026 guide "Skills explained." Skills are folders of instructions, scripts and resources, and subagents are self-contained agents for specific workflows. The guide illustrates the point with two pairings. A python-developer subagent uses the pandas-analysis Skill to perform data transformations following the team's conventions. A documentation-writer subagent uses the technical-writing skill to format API documentation consistently.